# Worked Example: Choosing Between Versions of a Claude Prompt

A developer is writing a Claude prompt that labels product reviews as positive or negative. The first draft reads:

```text
Label this product review as positive or negative.
```

**Step 1: Pick a path.** Three options typically follow a draft. The developer can test it once and accept it, test it a few times and tweak it for a corner case or two, or run it through an evaluation pipeline that scores it and then iterate on objective data. She chooses the pipeline.

**Step 2: Measure before changing anything.** Prompt evaluation is automated testing of a prompt. She tests the draft against expected answers, the correct label for each review, and reads through the outputs for errors. Starting here gives her a foundation for measuring every later improvement.

**Step 3: Apply prompt engineering techniques.** Version B structures the prompt with XML tags:

```text
Label the review as positive or negative.
<review>
The strap broke after two days.
</review>
```

Version C uses multishot prompting, which adds several examples to the prompt:

```text
"Arrived early and fits well." -> positive
"The zipper jams every time." -> negative
Label the next review the same way.
```

**Step 4: Compare.** Evaluation allows different versions of the same prompt to be compared, so she scores B and C against the same expected answers as the draft. With a reliable measure of effectiveness in place, she can try either approach and know which one works better for this task.